# Design note: Claude Code session choices that change what you see later

Three controls in the Claude Code CLI decide whether a dialog or a session shows up afterward, and each has its own scope.

## **Don't ask again** in the summary dialog

When resuming, you may get a dialog with a **Resume from summary** option, which continues from a saved background summary and so uses less of your usage limit. Selecting **Don't ask again** there also switches off a second dialog, "Resume this conversation?", the one that estimates how much of the 5-hour limit a saved conversation would use.

## **Continue, and don't ask again** in the account dialog

"This session belongs to another account" appears when your sign-in changed after the conversation started. This option keeps you in the original conversation on your current sign-in, and that account receives the history, including files Claude read. Its scope extends to your other sessions from the original sign-in, which can then share their history with the current account without any dialog. Deleting the `approvedAccountMoves` key from `~/.claude.json` makes the dialog appear again.

## `CLAUDE_CODE_FORCE_SESSION_PERSISTENCE=1`

An interactive session started inside another session, such as in a terminal window that Claude opened, is hidden from the session picker in terminals you opened yourself, and `claude --continue` skips it there. You can still run `claude --resume <session-id>` with the ID from the transcript file's name, unless the session wasn't saved. Setting `CLAUDE_CODE_FORCE_SESSION_PERSISTENCE=1` at startup makes the session you are starting appear in the picker. Sessions in a tmux server that Claude started are listed already.